Not everything can move when a US K-12 school or district migrates existing accounts into its Claude for Teachers organization, so teachers should save a copy of their data while the 30-day window is still open. If the export doesn't work for someone, that person needs to reach Support ahead of the deadline. The export and download are done from Organization settings > Data and privacy.